A business school lecturer is preparing a class on whether betting prices say anything about where a cryptocurrency is heading. She wants a real example of a price outlook derived from bets, plus enough background for students to examine how it was made.

The Polywhaler plugin for Claude provides Polywhaler's hourly Bitcoin price forecast. The forecast is fitted to Polymarket and Kalshi price markets, so its inputs are prediction markets on two venues. Along with the forecast, the plugin supplies its source markets and its history.

Those three parts give her a simple plan. She asks Claude for the current forecast, then for the source markets it was fitted to, then for the history of earlier forecasts. The forecast is Polywhaler's own, which is how she should attribute it on her slides. Access needs a Polywhaler account on the Quant plan.